In the Claude Compliance API, an `admin_request_created` activity records that an organization member created an admin request. The kinds of request it covers are a seat upgrade, a role upgrade, a limit increase, a request to join the organization and an end-user invite. The activity carries a `request_type` string. It is returned by `GET /v1/compliance/activities` and can be selected with the `activity_types[]` filter:

```
GET /v1/compliance/activities?activity_types[]=admin_request_created
```